Nine sections take a reader from the company itself out to its market and finally to its risks. The first five concern the business: Company Overview, Company History, Management Team, Products & Services, and Customers & Go-to-Market, in that order. Sixth comes Industry Overview, seventh Competitive Landscape, and eighth Market Opportunity (TAM, meaning total addressable market). Risk Assessment is ninth and last. That ordering defines the Company Research report written in Task 1 of the initiating-coverage skill, an equity-research skill in the `anthropics/financial-services` repository on GitHub.